For invoicing work in a Qonto business account, Claude has tools covering client invoices, supplier invoices, and credit notes. Client invoices have `create_client_invoice`, `get_client_invoice`, `change_client_invoice_status`, and `delete_client_invoice`. Supplier invoices have `change_supplier_invoice_status`, while credit notes have `create_credit_note` and `get_credit_note`. All of them appear in the tool list of Qonto MCP, from the Qonto plugin in the Claude marketplace.